An account whose identity provider reports `email_verified` as explicitly `false` can't sign in to the Claude apps gateway. No gateway setting overrides that rejection, and verification has to be fixed on the identity provider's side. A rejected email domain, which points to `allowed_email_domains`, or a failed id_token validation produces the same result. Providers that put the email address in a differently named claim are handled with `oidc.email_claim`. In each of these rejections, the developer sees "Sign-in could not be completed" on the gateway's `/oauth/callback` page.